**Where the answers are in an ended summarization batch**

Imagine 200 article-summary requests sent to Claude in one Message Batch, and processing has ended. All 200 now have a result, yet some may contain no summary. Those that hit an error, were stopped by a cancellation, or ran into the batch's expiration are labeled `errored`, `canceled` or `expired`, and you aren't billed for them. The requests that worked, with the message included in the result, carry the fourth type, `succeeded`.